**Q: Hi all, I've been chatting with Claude Sonnet 5 about news in my industry and started wondering how far its knowledge actually goes. Anyone know?**

Claude Sonnet 5 was trained on data up until January 2026. That month is its knowledge cutoff, the point at which the model's training data stops. If your industry news dates from February 2026 or later, Claude Sonnet 5 may not be aware of it, and what it says about those developments may be inaccurate. The other Sonnet versions differ: Claude Sonnet 5.5 has training data up until June 2026, and Claude Sonnet 4.6 has training data up until August 2025, so the exact version name matters here.